**What Save changes does on an invoiced organization's live app**

**Save changes** is the whole procedure for editing a live Linked billing app when the owning organization has invoiced billing. That term covers organizations that Anthropic invoices for API usage and that don't buy prepaid credits. The click saves the edit, and the Claude Console follows it with no confirmation step, no domain check and no review by Anthropic. This behavior belongs to Claude Platform OAuth, a beta service that can change.